**The life of a Linked billing customer's OAuth tokens**

Linked billing, part of the Claude Platform OAuth beta, gives an operator a set of OAuth tokens for each customer it links. They originate in the code exchange that takes place during linking. That exchange returns the customer's tokens along with a connection ID. A *connection* is the record that ties the customer's Claude organization to one of the operator's user profiles.

The *access token* is the credential sent with requests to Claude, and it is valid for 1 hour at most. The *refresh token* buys a new pair of tokens and should be used before the access token runs out. An operator receives a refresh token under two conditions: **Offline access** is turned on for the app, and the customer approved `billing:attribution offline_access`. When a customer's approval left out `offline_access`, the remedy is a second approval. It replaces the existing connection, and no unlink is required first.

A successful refresh returns a new `access_token` and a new `refresh_token`. Their lifetimes arrive in `expires_in` and `refresh_token_expires_in`, both counted in seconds. The refresh token that was sent is superseded by the new one, and the previous access token stops working within a few minutes.

Refresh tokens are single-use, with one allowance: a token may be repeated once within 30 seconds, to recover a response that was lost. A repeat more than 30 seconds after first use ends the connection, and the customer has to be linked again.

The chain of refreshes has a fixed end. A refresh token lasts at most 1 year counted from the code exchange, and refreshing does not move that date. The operator links the customer again before the year is up.